# Enterprise Managed Auth: questions from connector developers

**What does the feature do for a customer?**
An organization on a Claude Team or Enterprise plan can connect its users to your MCP server without routing each of them through an OAuth consent screen. Once an administrator has completed the setup, Claude makes the connections automatically.

**With no consent screen, how does Claude obtain a token?**
The user is already signed in to Claude. Claude calls `POST /token` on your authorization server with the jwt-bearer grant and a signed JWT known as an identity assertion. If validation succeeds, your server replies with an `access_token`, and Claude attaches it as a Bearer token to the tool calls it sends to your MCP server.

**What do I have to build?**
The work has five parts. Your authorization server accepts and validates identity assertions. Customer administrators get a way to register a trusted issuer of those assertions. You add express admin setup, which is recommended. You then test the implementation, and finally you declare support on your directory listing. Anthropic marks only Verified listings as supporting the feature.

**I registered Claude by entering a client ID and secret in the developer portal. Will these sign-ins use them?**
They won't. Send an email to `mcp-review@anthropic.com` that states the name of your listing and its exact server URLs. The secret doesn't belong in that email.